**I'm new to managing Claude Tag Bundles from Ruby. Which SDK version lets me create one or change its name?**

Use Anthropic Ruby SDK 2.25.0 or later. That version, released on 2026-12-22, added support for creating and renaming Claude Tag Bundles. It also added support for Claude Tag Bundle credentials and domains.

One related feature came earlier: version 2.21.0, released on 2026-12-14, added read-only repositories to Claude Tag Bundles. A project on 2.21.0 through 2.24.0 therefore has read-only repositories, but it needs an upgrade to 2.25.0 for creating bundles, renaming them, and working with their credentials and domains.